**What an always-on agent keeps in memory**

An always-on agent works in brief periods of activity, called runs, separated by long stretches asleep, and it relies on memory for continuity between them. Anthropic's guide "Building always-on agents" (William Hu, November 13, 2026) recommends that this memory hold four types of content.

*User instructions* are whatever the user has said about how the agent should behave. They belong in their own file, which is loaded at the start of every run. The user won't always be around to steer the agent, so the instructions have to carry over between runs.

*User notes* record what the agent has learned about the user, such as their role, their preferences, or corrections they have given. One file is enough to begin with, and several small files can replace it as the notes grow. Once the notes are split, only an index is loaded at the start of each run, and the agent pulls individual files into context when it needs more detail.

*Past messages* track what the agent has already told the user, so that nothing is repeated. The record can be a separate file loaded at the start of each run. Alternatively, the worker, the background service that starts runs, can load the agent's last few messages with the user.

*Task progress* is one file per ongoing task, covering what has been done and what is left. A new run can read the file and pick up where the previous run stopped. Here too, a run begins with only an index.

All four types are saved during a run. A developer can also add dreaming, which reviews past sessions (the transcripts of messages and tool calls) to curate memories. Dreaming can replace outdated entries and find patterns that only show up across many runs.